**A test double that guessed from the HTTP verb**

For a pottery-studio scheduling assistant, a developer built a fake server so that tests run offline. It assumes that every `DELETE` request requires a permission ending in `delete`. A teammate spots that the rule is wrong for removing a saved login.

Claude Models on Google Cloud (Anthropic managed) stores such credentials inside vaults, and the IAM permission `vaults.update` authorizes four routes, one of which is a `DELETE`:

```
POST   /v1/vaults/{vault_id}
POST   /v1/vaults/{vault_id}/credentials
POST   /v1/vaults/{vault_id}/credentials/{credential_id}
DELETE /v1/vaults/{vault_id}/credentials/{credential_id}
```

The fake should therefore require `vaults.update` for deleting a credential. `vaults.delete` applies only to `DELETE /v1/vaults/{vault_id}`, which removes the vault. Archiving a credential is a third case: `POST /v1/vaults/{vault_id}/credentials/{credential_id}/archive` needs `vaults.archive`. All three permissions come with `roles/claude.user` and `roles/claude.admin`, and `roles/claude.viewer` has none of them.